**Match reports at the top setting**

A football news site produces match reports from live statistics with thinking switched off. An editor asks for richer write-ups of cup finals, so the developer raises `output_config.effort`, the effort level, to `xhigh` and leaves the thinking setting alone. The Claude API responds with a 400 `invalid_request_error`:

```text
output_config.effort 'xhigh' is not supported when thinking is disabled on this model. Use effort 'high' or below, or enable thinking.
```

Some Claude models cap effort whenever thinking is off, whether it was turned off with `"disabled"` or with `"between_tools"`. On those models, both `xhigh` and `max` trigger a 400, so trying `max` would fail too. The site can stay at `high` or below with thinking off. For finals at `xhigh`, it can omit the `thinking` field or send `thinking: {"type": "adaptive"}`; these models reject `"enabled"`.